**Getting a development environment ready for the Ruby SDK**

Two steps prepare a machine for working on the Anthropic SDK for Ruby. First comes the right Ruby: a contributor uses a version manager, either rbenv or asdf with the asdf ruby plugin, to install the version written in the repository's `.ruby-version` file, which should work with both tools. Second come the dependencies, all of which are installed by one script in the anthropics/anthropic-sdk-ruby repository:

```bash
$ ./scripts/bootstrap
```